**Community Moderator in MCP: requirements and approval**

Community Moderator is the Model Context Protocol (MCP) project's role for Code of Conduct enforcement and incident handling. It requires Member status, with no minimum time beyond that, plus composure, good judgment, discretion and fairness in sensitive situations, and working knowledge of the Code of Conduct. One Core Maintainer or Lead Maintainer both sponsors and approves the candidate. The role is a parallel track that can be combined with any other role. Technical advancement does not depend on it, and moderation work counts toward every role.